**A closed block is not enough to run a tool**

Executing a tool as soon as its streamed block closes is unsafe under strict tool use (`strict: true`, schema enforcement on tool inputs) in the Claude API. The stream could still finish with an `error` event or a different stop reason, in which case the final call may be partial and closed blocks shouldn't be run either. Wait for the end of the stream and check two things: the last event is `message_stop`, and the stop reason is `tool_use`.